Last month, in some client repository, Ingrid wrote a very good prompt for auditing CSS. She freelances across a dozen projects and cannot remember which one it was, so she has started saving favorite prompts in a text file.

Claude Code's history picker, opened with Ctrl+R, can find it. Version 2.1.129, released May 6, 2026, made the picker default to searching all prompts across all projects, matching how it behaved before 2.1.124. Ingrid presses Ctrl+R from whichever project she has open and searches for a word she remembers using. When the results are too broad, for example because she only wants something she typed this morning, pressing Ctrl+S narrows the search to the current project or session.